**Q: Change review wants a rollback plan for each Enterprise Frontier Safeguards step. Which ones can actually be rolled back?**

Reversibility varies by step when you set up Enterprise Frontier Safeguards (EFS, in beta) on Claude Platform on AWS:

- **Organization access:** you can't undo it yourself. Removing it means contacting your Anthropic account team.
- **Customer-managed key** (your own encryption key, and the only optional step): attaching it is permanent, so there is no rollback.
- **Customer-owned storage** (your own bucket): partly reversible. You can change the bucket or stop using it, but stopping takes the workspace off EFS.

Add a note that the key and the storage can each turn on Access Transparency permanently. Settle these choices during planning, before any setup work starts.